A tooling developer wants to know exactly which endpoints her company's internal Claude Code sign-in and inference service exposes. She has started reconstructing them by watching network traffic from her laptop, which is slow and leaves gaps.

The service is Claude apps gateway, Anthropic's self-hosted gateway, and a running instance describes itself. It serves its own protocol reference at `GET /protocol`. She can fetch it from any deployed gateway, using her company's hostname:

```bash
curl https://claude-gateway.internal.example.com/protocol
```

The reference describes the endpoints the gateway exposes to Claude Code clients: SSO sign-in, inference, managed settings delivery, model discovery, and telemetry.

Anything she builds on it needs upkeep. Breaking changes to the protocol are announced in advance, but indefinite backwards compatibility isn't guaranteed.